**Changing what each run is asked to do**

Keepers at a public aquarium get a recap of feeding logs from a Claude Managed Agents deployment. They now want skipped feedings listed first, and the developer scans the YAML for the request text without finding it.

In a deployment file for `ant apply`, the repo-syncing command of Anthropic's `ant` CLI (2.18.0 or later), the message that starts each run is the Markdown body. The frontmatter above it is the deployment create body. Among its fields, it can reference the agent and environment by relative path.

```markdown
---
# deployments/nightly.md
agent: ../agents/summarizer.md
environment_id: ../environments/cloud.yaml
---

Recap the feeding logs, listing skipped feedings first.
```

The developer edits that last line and applies the file with `ant apply deployments/nightly.md`.